**Q: I assumed plain JavaScript would be the safer thing for an agent to generate, since there's less to trip over than in TypeScript. Does Anthropic agree?**

Anthropic recommends the opposite in most cases. Its September 29, 2025 article "Building agents with the Claude Agent SDK" says it is usually better to generate TypeScript and lint it than to generate pure JavaScript, because that route provides multiple additional layers of feedback.

The advice follows from how the article treats verification. It calls code linting an excellent form of rules-based feedback, meaning feedback built on clearly defined rules plus an explanation of which ones failed and why. It also says that the more in-depth the feedback is, the better.